**Parent organization ID and Tenant Restrictions**

The parent organization ID is an extra value required in the Tenant Restrictions header for organizations that use, or are setting up, Centralized Management. It is added to `anthropic-allowed-org-ids`, the proxy-injected list of organizations allowed to reach Claude, alongside the regular organization UUID. In Claude, find it under Organization settings > Organization and access. In Console, it is under Settings > Organization. Tenant Restrictions are available to Enterprise plans and Console organizations.